An agent created for an aquarium's visitor Q&A kiosk came out differently from what its developer intended. He built the request from several flags and suspects that one of them didn't turn into the field he expected, but the normal output shows only the result.

Adding the global `--debug` flag to a command in Claude Platform's `ant` CLI prints the full HTTP request and the full HTTP response. Both go to stderr, so he can redirect them to a file apart from the regular output:

```bash
ant beta:agents create \
  --name "My Agent" \
  --model '{id: claude-opus-5-6}' \
  --debug 2> debug.log
```

The log lets him compare what was sent for this beta agent command with what came back. Because `--debug` is global, it works on other `ant` commands in the same way.